**What a log line needs when reasoning disappears mid-conversation**

When a Claude Mythos 5.2 conversation loses earlier reasoning, the logs must place the request, show the API's reaction and expose what changed. The conversation id, turn index and request id place it. The replayed thinking-block count, all `input_transformations` entries, the HTTP status and any 400 error text show the reaction, along with the unpublished `anthropic-thinking-prefix-mismatch` header when one arrives. A client-side digest of the bound `system`, `tools` and `messages` exposes the change. That set is the per-request telemetry for preserved thinking on the Claude API, in production and in the `drop_block_probe.py` test script.